While reviewing how presentations get restyled, a Python developer asks how the colors are actually set in the file and whether text will stay sensible on both dark and light slides. The `brand-guidelines` skill addresses both points. It is a set of custom instructions for Claude, shown in Anthropic's November 19, 2025 article "How to create Skills", that applies Anthropic's official colors and typography.

Colors are given as RGB values for precise brand matching, and they are applied through the `RGBColor` class of python-pptx. The skill says this maintains color fidelity across different systems. For text, it lists "Smart color selection based on background", so the color chosen depends on what lies behind the words. It also preserves text hierarchy and formatting while restyling.